In Anthropic's ip-legal plugin (claude-for-legal repository), the cold-start interview asks which IP areas the user works in, and the answer determines which skills are enabled. Trademark enables `/clearance` and `/cd`. Patent enables `/fto` and `/infringe`. Copyright enables `/takedown`, and open source enables `/oss`. A user who picks only trademark skips the patent, copyright and open source (OSS) interviews entirely.